**Six levels behind a Slack workspace's environment and guest policy**

Six nested attributes describe where a connected Slack workspace's environment or guest policy can come from in the Anthropic Terraform provider: `default`, `slack_channel`, `slack_default`, `slack_grid_channel`, `slack_parent_channel` and `slack_workspace`. Every one of them is read-only. To find the settings level behind either value, look in the `anthropic_beta_claude_tag_slack_workspace` resource, where the six appear under each of two blocks, one for `environment_id` (where Claude's sessions run) and one for `guest_policy` (Claude's behavior while a Slack guest is in a channel):

```text
sources.environment_id
sources.guest_policy
```